Two sets of steps exist for putting a Google Cloud KMS key to work as a customer-managed encryption key (CMEK) in Claude: one for Claude Platform, which attaches the key to a workspace, and one for Claude Enterprise, which applies it to the whole organization. A third product has no separate procedure. If you run Claude Models on Google Cloud (Anthropic managed), take the Claude Platform steps to add, verify and permanently attach the key, holding the `roles/claude.admin` IAM role.